**`/invite @Claude` and full channel history**

The Slack command `/invite @Claude`, run from inside a public channel, adds Claude as a member of that channel. Membership matters because Claude Tag (Claude in Slack) needs it to read a public channel's full history. Without membership, Claude is limited to what its Slack search finds. Use the command when Claude tells you it can't read a public channel.

```text
/invite @Claude
```